You have written a handler that should launch your Claude Managed Agents (beta) self-hosted worker on demand, and now something has to call it. Open the webhook settings in the Claude Console and define an endpoint there. The endpoint has to be reachable by Anthropic, which is the cost of avoiding an idle poller. For the event it listens to, choose `session.status_run_started`. On-demand triggering of this kind is available with the SDK workers for Python, TypeScript, and Go, while the `ant` CLI worker claims work only through always-on polling.